**Telling Claude Fable 5.1 to act without asking makes me nervous about deletes and restarts. Any guardrail in the suggested prompt?**

Yes. The autonomy system prompt block that Anthropic recommends for Claude Fable 5.1 closes with a check on state-changing commands:

```text
Before running a command that changes system state (such as restarts, deletes, or config edits), check that the evidence actually supports that specific action. A signal that pattern-matches to a known failure may have a different cause.
```

Suppose a log line resembles a problem that a service restart fixed before. Resemblance alone doesn't justify the restart; the evidence has to point to that particular action. Separately, the same block has the model stop for destructive actions rather than proceed unasked.